`StdioClientTransport` takes the `command` and `args` for a local Model Context Protocol (MCP) server, and an MCP `Client` connects through it. They are imported from `@modelcontextprotocol/sdk/client/stdio.js` and `@modelcontextprotocol/sdk/client/index.js` respectively. The connected `mcpClient` then supplies tools, prompts and resources to the beta MCP helpers of the Anthropic TypeScript SDK, such as `mcpTools`.

```typescript
import { Client } from "@modelcontextprotocol/sdk/client/index.js";
import { StdioClientTransport } from "@modelcontextprotocol/sdk/client/stdio.js";

const transport = new StdioClientTransport({ command: "mcp-server", args: [] });
const mcpClient = new Client({ name: "my-client", version: "1.0.0" });
await mcpClient.connect(transport);
```